**Q: All of my app's customers share my Claude API organization. Can Anthropic distinguish one customer from another in that stream, and would I have to reveal who they are?**

Anthropic can distinguish them if you use user profiles, and you don't have to reveal identities. An end customer is someone who uses Claude through your product or platform. You create a user profile for each one and send the profile's ID with every request you make for them. Anthropic can then tell that customer's API traffic apart from your own usage and from the traffic of your other end customers. Neither creating nor using a profile requires you to share identifying information about the person or business behind it.